**Why appending one word to an earlier message can fail a request**

Adding " Thanks!" to a user's original question was enough to get a 400 from the Claude API in a Claude Cookbook test on Claude Sonnet 5.5, although the replayed thinking block was untouched. On this model, a thinking block is bound to the conversation that produced it (system prompt, tools and earlier messages), so an edit upstream leaves it mismatched. Rejection is the default for accounts created on or after August 31, 2026. An older account requests it through the beta header `thinking-binding-controls-2026-08-01` and the setting `prefix_mismatch_behavior` at `"error"`:

```python
thinking = {
    "type": "adaptive",
    "display": "summarized",
    "block_binding": {"prefix_mismatch_behavior": "error"},
}
```